**Q: Planning a weekly cleanup agent that calls a CLI needing a token. Can Claude Managed Agents cover both the timing and the secret?**

A: Both pieces arrived in Claude Managed Agents on June 9, 2026.

For timing, scheduled deployments ran sessions on a cron schedule, so you did not need to manage a scheduler of your own. A weekly run is that kind of recurring schedule.

For the token, vaults gained environment variable credentials. These securely injected secrets into the agent's sandbox, and they were meant for CLIs, SDKs, and other services that authenticate through environment variables. If your CLI reads its token from an environment variable, store the token as this credential type in a vault.